Leave out `name` when you declare Claude's ability to operate a browser that your application runs. The Messages API entry for it holds a single key, `type`, and nothing else is needed in that object. A Python SDK request shows where it sits:

```python
client = anthropic.Anthropic()

response = client.messages.create(
    model="claude-opus-5-6",
    max_tokens=2048,
    tools=[{"type": "browser_toolset_20260801"}],
    messages=[
        {
            "role": "user",
            "content": "Open example.com/docs and tell me how to get started.",
        }
    ],
)
```

That `type` value, `browser_toolset_20260801`, is the tool type of the browser use tool.